Porting a library-catalog agent's admin tool from Python to a shell script looked simple: same API key, same URL. The developer copied over the key and the version header, and noticed that the Python code never mentioned any other header when it listed stored logins.

The SDK was adding one. Vault and credential endpoints in Claude Managed Agents (vaults store secrets that Anthropic manages for the developer) require `anthropic-beta: managed-agents-2026-04-01` on top of `anthropic-version` and an API key. `client.beta.vaults.*` calls set it automatically; hand-written requests must include it.

```bash
curl https://api.anthropic.com/v1/vaults \
  -H "anthropic-version: 2026-10-21" \
  -H "anthropic-beta: managed-agents-2026-04-01" \
  -H "x-api-key: $ANTHROPIC_API_KEY"
```

The key can also go in `Authorization: Bearer <key>`. The beta header should not be applied to every request: memory store endpoints use `agent-memory-2026-07-22` instead, and sending both headers there returns a 400.